The Mintlify connector for Claude, which lets Claude search, read and edit documentation, provides 15 tools. In the order given on its Claude marketplace listing, they are `checkout`, `save`, `discard_session`, `read`, `search`, `list_nodes`, `get_session_state`, `diff`, `edit_page`, `write_page`, `create_node`, `update_node`, `move_node`, `delete_node` and `update_config`.